**Where's the button to install my Claude artifact as an app? I can't find it.**

Open the artifact in the main Claude Desktop window, open its title menu or right-click it, select "Install as app," then select "Install." The option may sit under Details, and it also appears under Share. An artifact can build its own install button if you ask for one. Claude asks you to confirm on every path.

If the option is missing from this beta feature, check three things:

- Update Claude Desktop: Claude > Check for Updates on macOS, or Help > Check for Updates under the menu button (☰) on Windows.
- On Team and Enterprise plans, ask an owner whether it's turned on.
- Some artifact types can't be installed, such as those made from a template.